The owner of a small bakery chain tried a visual builder that promised automation without code. She still ended up drawing branches and deciding what should happen when a step failed, and she abandoned the project. Aymeric Zhuo, co-founder of Agemo, the company behind the CodeWords automation platform, described this problem when he said that automation "still requires a technical mindset and has a high barrier to entry even with visual no-code builders." Anthropic's case study on CodeWords gave the reason: traditional automation platforms force users to think like programmers, mapping out logic flows and error handling manually. CodeWords, which uses Claude, instead lets non-technical users create automations through conversational AI chat.